ai-snippet-builder is the Enginy plugin skill for personalizing one line across a sequence of outreach messages. As described in the Claude marketplace listing, it creates reusable AI snippets, which can serve as opening lines, proof points or buying signals. The snippets come with a fallback that applies when a detail is missing.